**Three roles in Workload Authorization Grant, compared**

Workload Authorization Grant (WAG) is an open, OAuth-based standard for giving agents their own credentials, each of which is also called a WAG. Three kinds of participants can adopt it: agent platforms, MCP servers and identity providers. The examples below reflect Anthropic's announcement of December 8, 2026.

| Role | What it does with WAGs | Purpose | Examples |
|---|---|---|---|
| Agent platform | Issues them | Agents operate across an organization with access its security team can see and control | Claude Managed Agents, Claude Tag |
| MCP server | Accepts them | Agents take actions in the server, and every request is tied to a specific agent | The MCP servers of Datadog and PostHog |
| Identity provider (IdP) | Sits between agents and MCP servers | A server trusts a company's identity provider rather than every agent platform separately | Defakto (supported WAG); Okta (was building support) |

On the issuing side, Claude Managed Agents produces WAGs from a credential vault. Long-running agents can therefore reach MCP servers without stored API keys. Claude Tag gives admins a control called federated agent access, which they use to choose the Slack channels that can reach a system.

The accepting side gains attribution, since an MCP server that takes WAGs can connect each request to one particular agent.

The identity provider changes what a server has to trust. With one in the middle, the server needs to trust only the company's identity provider. Defakto, the provider that already supported WAG on the announcement date, is an agentic IdP.